Creating a Bundle through the Claude Tag API is not safe to repeat: sending the request twice yields two Claude Tag Bundles. An `Idempotency-Key` can't guard against this, as no endpoint of the API takes one. When the create request times out or returns a `5xx` error, wait briefly, list your Bundles to see whether the new one exists, and only then decide to resend. The API is in beta and open to Claude Enterprise organizations only.